**When I add a Drive file to Claude, what does it actually receive? Wondering about images, multiple tabs, and big files.**

For each Google Drive file that you pick and add to a Claude chat or project, Claude gets a text version:

- **Google Docs** are converted to Markdown, and the document's images are left out.
- **Google Sheets** are converted to CSV, with every tab included.
- **Google Slides** are converted to plain text.

Size has a limit set by Google, which caps exports of Docs, Sheets, and Slides at about 10 MB. When a file is over that cap, Claude receives its name and details but none of its content.